A hardware maker lets an agent analyze unreleased product designs. Its infrastructure lead has trimmed the sandbox's allowed hosts down to `api.anthropic.com` and believes that nothing can leave now. The setup is Claude Managed Agents (beta), self-hosted on GKE with Dataplane V2 through the `cma-sandboxes` Helm chart, with `egress.mode` set to `fqdnGke`.

The API host is itself a way out. Code running in the sandbox can call the Claude API with a Developer API key of its own. With that key, it can use features that contact other servers, such as the MCP connector, and pass data along that route.

The chart doesn't stop this. Its controls decide which hosts a sandbox may reach, and they have no say over what gets sent to those hosts. Closing the path takes a proxy outside each sandbox that forwards only that session's API calls, with every other route to the API blocked.